**Q: My understanding is that cash-flow-snapshot produces three deliverables on every run. Is that right?**

That's right. The cash-flow-snapshot skill in Anthropic's small-business plugin marks three outputs as "always": a chat summary, an XLSX workbook, and a forecast page. The chat summary is the concise version shown in the conversation, the workbook is a downloadable file with three sheets, and the forecast page presents the full forecast in the format the business owner prefers. One rule governs how they relate: the forecast page is delivered alongside the chat summary and never instead of it, so the owner sees the 30/60/90-day numbers in chat even when a separate page exists.